Approvals, assessment reports, guidance, regulations and clinical trials are the five kinds of material listed for a group of authorities made up of Germany's BfArM/PEI, TGA, Swissmedic, Health Canada and the UK's MHRA. That group appears among the datasets of Rhizome AI, according to the plugin's listing in the Claude Marketplace on claude.com.